**Reading a tool's response and duration in a hook (TypeScript Agent SDK)**

A tool's response reaches a TypeScript Agent SDK hook in `tool_response`, typed `unknown`, when `hook_event_name` is `"PostToolUse"`. The same input gives `tool_name`, `tool_input` and `tool_use_id`. It may also include a numeric `duration_ms` and, for a tool from an MCP server on Agent SDK v0.3.274 or later, `mcp_server`. The type that bundles these fields with `BaseHookInput` is `PostToolUseHookInput`.

```typescript
function logResult(input: HookInput) {
  if (input.hook_event_name === "PostToolUse") {
    console.log(input.tool_name, input.duration_ms, input.tool_response);
  }
}
```